An engineering manager reviewing sample agents has one question for his team: when you hand the resume example nothing but a name, where do the facts come from? He had assumed someone would need to paste in a biography first.

In the Resume Generator demo for the Claude Agent SDK (anthropics/claude-agent-sdk-demos repository), research comes first. Step one uses `WebSearch` to look into the named person's professional background, drawing on LinkedIn, company pages, news and GitHub. The later steps follow from that: the demo gathers the person's current role, past experience, education and skills, generates a JavaScript file that creates the resume with the `docx` library, and executes it to produce a `.docx` file. The name is supplied at launch with `npm start "Person Name"`, after `npm install`.